Whether artifacts may exist and whether they may call connectors are two decisions in claude.ai admin settings for Team and Enterprise plans. An artifact is an interactive page that Claude Code publishes, and a connector call is how such a page fetches live data through an MCP connector. An Owner who wants to govern those calls won't find the control in the **Artifacts** toggle. It sits under **Organization settings > Capabilities** and is named **Enable artifact connectors**.